**How to lay out a new Claude skill on disk**

These steps follow the technical requirements in Anthropic's "The Complete Guide to Building Skills for Claude".

1. **Name the folder in kebab-case**, meaning lowercase words joined by hyphens. `notion-project-setup` is valid. `Notion Project Setup` (spaces), `notion_project_setup` (underscores) and `NotionProjectSetup` (capitals) are not.

2. **Create the main file as `SKILL.md`.** The name is case-sensitive, and variations such as `SKILL.MD` or `skill.md` are not accepted. It is the only required item in the folder.

3. **Add optional directories as needed.**

```
your-skill-name/
├── SKILL.md      # Required - main skill file
├── scripts/      # Optional - executable code
├── references/   # Optional - documentation
└── assets/       # Optional - templates, etc.
```

4. **Leave README.md out of the skill folder.** All documentation goes in SKILL.md or references/. If you distribute through GitHub, you will still want a README at the repository level for human users.

5. **Open SKILL.md with YAML frontmatter**, a block of fields between `---` lines. The guide calls it the most important part, because it is how Claude decides whether to load the skill. Two fields are enough to start:

```yaml
---
name: your-skill-name
description: What it does. Use when user asks to [specific phrases].
---
```

The `name` must be kebab-case without spaces or capitals, and it should match the folder name.

6. **Add optional fields if they apply.** Use `license` when making the skill open source (MIT and Apache-2.0 are common). Use `compatibility`, 1-500 characters, for environment requirements such as the intended product, required system packages or network access. Use `metadata` for any custom key-value pairs; the guide suggests author, version and mcp-server.